The Claude API records how its most recent deliveries to an organization's OpenTelemetry destination went, although the recorded values may trail the latest deliveries. The beta Telemetry Destinations endpoints describe these results at two levels. Results for one signal of a destination use the object `BetaTelemetryDestinationSignalDeliveryHealth`, and results for the destination use `BetaTelemetryDestinationDeliveryHealth`.